**Is there a quick way to check my Claude plugin's files before I push?**

Yes. With Claude Code, Anthropic's command-line coding tool, installed, run this in your terminal:

```bash
claude plugin validate
```

The command checks the plugin's manifest and its component files, and the time to run it is before you push. Checking files is one job among several, and Claude Code has other tools for the rest. To try the plugin's skills and commands hands-on, start Claude Code with `claude --plugin-dir`, which loads the plugin from a local folder. To compare Claude's results with and without the plugin, use `claude plugin eval`, whose runs count against your plan's usage or API bill.